A sales operations specialist at a software reseller is connecting two applications in Celigo. One stores a customer's region as a code and the other expects a name, some fields should be filled only for certain accounts, and he wants values from the reply carried forward.

His task is a field mapping, which defines how data in one record fills the fields of another. The Celigo plugin in the Claude marketplace provides the `/celigo-mapping` command, which builds a Celigo field mapping (Mapper 2.0 / Transformation 2.0). It covers extracts, lookups, conditionals, and response mapping. His requirements line up with those parts: extracts for pulling values from the record, lookups for the region code, conditionals for the account-specific fields, and response mapping for the values that come back in the reply.